# Troubleshooting: ultrareview won't review my change

Ultrareview is a code review feature of Claude Code, started in a session with `/ultrareview` or `/code-review ultra`. Match the text on screen to one of the entries below.

**Symptom:** the message contains `but its shell has moved to`.
**Where it comes from:** `/code-review ultra` or `/ultrareview`.
**Fix:** start a new session in the repository you want reviewed, and run the review from that session.

**Symptom:** `Diff is too large for ultrareview` or `PR #<N> is too large for ultrareview`.
**Meaning:** ultrareview has a size limit on what it reviews. The first wording refers to a diff. The second refers to a pull request, with its number in place of `<N>`.

**Symptom:** `Ultrareview clones <owner>/<repo> in the cloud with the GitHub account connected to your Claude account, and none is connected`.
**Meaning:** the cloud clone of the repository is made with the GitHub account linked to your Claude account, and your Claude account has no such link. The missing piece is the account connection, so the size of the change and the session's location aren't what this message is about.

**Symptom:** `The GitHub App preflight failed transiently (network or service hiccup) — retry in a moment to start from GitHub instead`.
**Meaning:** a preliminary check involving the GitHub App hit a temporary network or service problem.
**Fix:** wait briefly and try again.

Of these four messages, only the last one describes the problem as transient and asks for a retry. The others point at the session's location, the size of the change, or the GitHub connection.